Who created the certificates? Answer that before applying the figures of 90 days for a server certificate and 5 years for a certificate authority (CA) to a Claude Enterprise MCP tunnel. A team that supplies its own certificates has different upkeep, so it shouldn't take that schedule as its own. Those two lifetimes, along with the renewal and replacement duties that go with them, describe certificates created by the tunnel stack's setup component.